# Test plan: verifying a new Claude Tag block entry

Before you report a block as working, decide which tests can prove it. This plan covers a domain entry (a Bundle's allow or block rule) added with the Claude Tag API, which is in beta for Claude Enterprise organizations only:

```json
{
  "match": {"hosts": ["wiki.example.com"], "path_patterns": ["^/docs/"]},
  "action": {"type": "block"}
}
```

**Precondition.** Entries apply only to traffic through Agent Proxy. If you host the environment, confirm that its sessions route requests through an Agent Proxy, for example one that you run. Otherwise the entry has no effect.

**Pattern cases.** The pattern is RE2, tested on the decoded path with the query string dropped.

| Path | Does the entry match? |
| --- | --- |
| `/docs/plan` | Yes |
| `/docs/plan?v=2` | Yes |
| `/docs` | No |
| `/docs-old` | No |
| `/private/docs/plan` | No |

The unanchored pattern `/docs` would match all five.

**Invalid tests.** In an Anthropic-hosted environment, these say nothing about the entry. Fetch-tool pages, plain HTTP requests and some package installs follow the environment's network access setting. GitHub API calls and Git operations follow the repositories that Claude can use. Web search runs on Anthropic's servers, under no network setting.

**Coverage beyond one channel.** A pass in one channel doesn't show that the block holds everywhere. Also inspect the allow entries of all Bundles (`*` and `*.example.com` included), the credentials of all Bundles, and the environment of each channel. Look at each channel's own Bundle in claude.ai, because the API has no read access to it.